Covered Models are the exception to keep in mind when looking at zero data retention for Claude's shell command feature: the feature qualifies, but those models come with restrictions. For HIPAA readiness the feature is eligible as well. The commands themselves execute in the developer's environment, since this is a client-side tool. The feature in question is the bash tool of the Claude API.